The plugin marketplaces resource in the Claude Enterprise Plugins API includes three endpoints for working with existing marketplaces. The first one below finds a marketplace's ID, and the second looks up one marketplace by that ID. The third, a `POST`, sets the default installation setting for the plugins in that marketplace, where an installation setting controls who can use a plugin.

```
GET  /v1/organizations/plugin_marketplaces
GET  /v1/organizations/plugin_marketplaces/{marketplace_id}
POST /v1/organizations/plugin_marketplaces/{marketplace_id}
```